**Is there a dedicated "replay" or "history" method for reconnecting to Claude Managed Agents in Java, or can my polling call do that job?**

Your polling call covers it. The Java SDK's `client.beta().sessions().events().list(session.id()).autoPager()` is used in two situations. When polling, you loop over it and handle or print each event. When reconnecting mid-session, you loop over it to gather the ids of past events, so that the live stream's repeats can be skipped.

```java
var seenEventIds = new HashSet<String>();
for (var past : client.beta().sessions().events().list(session.id()).autoPager()) {
    Optional<Map<String, JsonValue>> obj = past._json().orElseThrow().asObject();
    seenEventIds.add(obj.orElseThrow().get("id").asStringOrThrow());
}
```

For the reconnect use, placement matters: run this loop after `streamStreaming(session.id())` has opened the stream, and before you begin reading live events from it.